**I've always sized eval budgets from the median prompt length in the dataset. A colleague says that's unreliable for our Claude app. Is she right?**

She is. Estimates built on dataset medians, or on surveys of historical logs, are routinely off by 2-4×. They miss what the eval really does when it executes: the mode flags in effect, the state of the cache, the number of turns an agentic loop takes, and any retries.

Run a pilot instead, on a handful of cases if the full set is expensive, and derive the estimate from the actual `usage` data recorded on those pilot rows. Use that data and nothing else, without blending in log or dataset figures.